**How to archive a federation issuer or rule in the Claude API**

Archiving a workload identity federation resource in the Claude API takes a `POST` request, authorized by an `org:admin` OAuth access token and not by an Admin API key. For a rule, the request is `POST /v1/organizations/federation_rules/{federation_rule_id}/archive`, known as Archive Federation Rule. For an issuer, the matching request is `POST /v1/organizations/federation_issuers/{federation_issuer_id}/archive`, known as Archive Federation Issuer. In each case the ID in the path picks the resource to archive.